**After migrating to a grant, I archived the previous credential, so its secret is gone. Correct?**

Don't count on it, since archiving can leave a secret stored. On self-hosted Claude Managed Agents, a `wag` credential uses a workload authorization grant (beta), which lets the server get an OAuth access token for the agent in place of a token that you supply. When it replaces an earlier vault credential for an MCP server, the cleanup has two parts. Once nothing uses the earlier secret, revoke it at the place where it was issued. Also delete its credential from the vault instead of archiving it. This applies to the replaced credential only, so leave the `wag` credential and its vault in place.